A furniture-assembly helper answers text questions, looks up parts with tools, and lets customers send a photo when stuck. Its developer sees costs jump on the turn where the first photo arrives and wonders whether reusing prompts is incompatible with pictures.

They are compatible. Prompt caching on the Claude API, which stores a processed prompt prefix for later requests, works alongside other features such as tool use and vision. Two kinds of change break the cache, though: changing whether the prompt contains images, and modifying tool use settings. Going from no images to one image is the first kind.

The developer can keep tool use settings constant throughout a conversation and expect a cache break when image presence changes. Comparing `cache_creation_input_tokens` and `cache_read_input_tokens` on that turn shows the effect.